`/client-comms-log` is the skill in Anthropic's legal-clinic plugin (claude-for-legal repository) that maintains one communications log per case for a law school clinic. Its integration with `/client-intake` fixes where each log begins: the first entry in every new case's log is the intake contact. The log is a file stored per case at this path:

```
~/.claude/plugins/config/claude-for-legal/legal-clinic/client-comms/[case-id]/log.md
```

Later entries are prepended, so the most recent one sits at the top.